**Are MCP tunnels generally available on Claude Platform? I assumed I could just start using them.**

Not yet. MCP tunnels on Claude Platform are in research preview, and you have to request access before you can try them. The request form is at https://claude.com/form/mcp-tunnels. An MCP tunnel carries requests from Anthropic to an MCP server on your side, by way of an outbound connection to the tunnel edge and a proxy that you run. Claude Enterprise has its own separate guidance for MCP tunnels, so look there if that is the product you use. On Claude Platform, submitting the access request is the first step.